# How to Install Skills from anthropics/skills in Claude Code

Skills are folders of instructions, scripts and resources that Claude loads for specialized tasks. Anthropic's GitHub repository anthropics/skills can deliver them to Claude Code as plugins. These steps take you from registration to first use.

**Step 1: Register the marketplace.** Run this command in Claude Code to add the repository as a Claude Code Plugin marketplace:

```
/plugin marketplace add anthropics/skills
```

**Step 2: Install a set of skills.** Two plugins are on offer, `document-skills` and `example-skills`, and there are two ways to install either one.

To install through the menus, make these selections in order:

1. `Browse and install plugins`
2. `anthropic-agent-skills`
3. `document-skills` or `example-skills`
4. `Install now`

To install directly, run the command for the plugin you want:

```
/plugin install document-skills@anthropic-agent-skills
/plugin install example-skills@anthropic-agent-skills
```

Notice that two different names are involved. The registration command uses the repository name, `anthropics/skills`, while the menu entry and the install commands use `anthropic-agent-skills`.

**Step 3: Mention the skill.** After the plugin is installed, you use a skill just by mentioning it in your request. With `document-skills` installed, for instance, you can ask Claude Code: "Use the PDF skill to extract the form fields from `path/to/some-file.pdf`"